Last week a developer named Sam had a rewritten invoicing module checked, and it passed. Yesterday he edited its code. His product owner now asks whether the module still counts as checked.

In the Code Modernization plugin for Claude Code, the record is `VERIFICATION.md`, written by `/code-modernization:modernize-verify`. It gives a verdict for each built module, PROVEN, PARTLY PROVEN or NOT PROVEN, and shows whether a person has signed it. The plugin's `modernize-status` command counts a built module as **not proven yet** in two cases: it has no `VERIFICATION.md`, or its `VERIFICATION.md` is older than the module's code or tests. Sam's edit puts the module in the second case, since the file now predates the code, so last week's verdict no longer stands in the status report.